**If I leave `matcher` off a `HookMatcher` in the Python Agent SDK, does the hook never fire? And what unit is `timeout` in?**

It's the opposite: a `HookMatcher` without a matcher matches every tool. `HookMatcher` is the wrapper you list under an event in the `hooks` option of `ClaudeAgentOptions`, and giving it `matcher="Bash"` makes its hooks run on Bash tool calls.

```python
HookMatcher(matcher="Bash", hooks=[validate_bash_command], timeout=120)  # Bash calls
HookMatcher(hooks=[log_tool_use])  # all tools
```

Here `validate_bash_command` and `log_tool_use` stand for your own async callbacks. As for timing, `timeout=120` allows the hook 2 minutes. Skip `timeout`, as the second line does, and the default timeout for that event applies.